**The render cycle of a callback in a Claude Code mod**

The render cycle is the pattern a control's callback typically follows in a Claude Code mod, a plugin whose JavaScript can draw in the interface. The callback changes its data, requests a redraw with `$.ui.invalidate('ui.render')`, then saves the value with `await $.store.set(key, value)`:

```javascript
onSubmit: async (value) => {
  if (!value.trim()) return
  notes = [...notes, value.trim()]
  $.ui.invalidate('ui.render')
  await $.store.set('notes', notes)
},
```

Saving doesn't load anything back. For the notes to return in the next local session, the mod has to read them from `$.store`, its key-value store, in a `session.start` hook.